The result that gracefully ends a Model Context Protocol (MCP) `subscriptions/listen` stream carries very little. Under version 2026-07-28 it must hold a string in `resultType` and a metadata object in `_meta`, typed as `SubscriptionsListenResultMetaObject`. Its body is otherwise empty, as the example shows. The type with this shape is `SubscriptionsListenResult`.

```json
{
  "resultType": "complete",
  "_meta": {
    "io.modelcontextprotocol/subscriptionId": "listen-1"
  }
}
```